**Triggers for Anthropic's on-call Claude**

Anthropic's Claude Tag on-call process has two triggers besides alert monitoring. A member of the CI team can report an issue in the on-call channel. Alternatively, anyone in the company can open an incident through an internal page; if it is marked as a CI infrastructure incident, a Slack channel is provisioned for it and the on-call Claude picks it up. Sachin Malhotra's key takeaway, in his August 18, 2026 article, is that the alerting process is deterministic while on-call escalation has both deterministic and agentic paths.